A maintenance supervisor is replacing the plant's work-order software and asks whether the plugin's skills care which brand he picks. In Claude for Manufacturing they read a system's state in the profile, not its vendor name. "CMMS connector live" means the CMMS line under `### Systems` says `live (custom)`, whichever maintenance system it names. In the same way, "ERP live" means the ERP line says `live (supported)`, whether it names Oracle NetSuite or Infor M3. His new system would be `file` until `custom-connector` connects it.

The line can also record whether connection options were discussed, as in this example:

```markdown
- **CMMS:** Limble CMMS - file - connector options reviewed 2026-09-08
```

If the Step 12 connector options for a system were deferred during onboarding, the line says `connector options not reviewed`.